**`effort` (Claude Agent SDK)**

`effort` is a Claude Agent SDK option that sets the effort level, meaning how much work Claude puts into its responses. TypeScript's `Options` and Python's `ClaudeAgentOptions` use the same name. It should not be confused with `effortLevel`, a settings file key that the TypeScript-only method `applyFlagSettings()` accepts at runtime in a streaming-input session, on the object that `query()` returns:

```typescript
await session.applyFlagSettings({ effortLevel: "high" });
```